`workspace.host_paths` is a metadata attribute in Cowork's OpenTelemetry events that lists the paths of the folders a user connects to a task. Neither content capture setting controls it. As a result, events carry the paths even when the `otlpContentCapture` key is `[]`. Where folder names can be sensitive, the remedy is to configure the telemetry backend to filter or redact the attribute. Cowork monitoring is available for Team and Enterprise plans.